**Q: We haven't written a playbook yet, so I figure /review-contract in Anthropic's legal plugin just refuses to run. Correct?**

It does not refuse. When no playbook is configured, the review-contract skill in the Legal Productivity Plugin tells Claude to inform you that none was found and to offer two options. One is help setting up a playbook, by walking through the positions your organization wants to define for key clauses. The other is a generic review that uses widely accepted commercial standards as the baseline.

The generic route carries a condition. The skill requires the review to note clearly that it is based on general commercial standards and not on your organization's specific positions.